A conference scheduling tool has Claude pull session details from speaker emails. The developer is about to write regular expressions for dates, contact addresses and slide links, and wonders whether common shapes like these are already built in.

Claude structured outputs, which constrain replies to a JSON Schema, support ten string formats:

- Time values: `date-time`, `time`, `date`, `duration`
- Addresses and links: `email`, `hostname`, `uri`, `ipv4`, `ipv6`
- Identifiers: `uuid`

For the scheduler, the session start fits `date-time`, the talk length fits `duration`, the speaker's contact fits `email`, and the slides link fits `uri`. A shape outside the list, such as a room code, can use the `pattern` keyword with a simple regex. These formats are available in JSON outputs and in strict tool use (`strict: true` on tools), which share one set of schema limitations.